**`drain` and the empty queue**

`drain` answers one question for the work poller, the Python, TypeScript and Go SDK helper that claims sessions from a self-hosted Claude Managed Agents (beta) environment: what to do when no work items remain. With the option on, polling stops as soon as the queue is empty. With it off, the poller waits for new work to arrive. Go code spells the option `Drain`.